An administrator fixing an agent flagged by risk detection in Claude Managed Agents can either make the change personally or pass it to Claude Code. Making the edit personally starts with a click on **Open agent**. Passing it along uses a prompt that can be read through **Show full prompt** and delivered through **Open in**, both of which are found under **Fix with Claude Code**.